**Q: Our team would happily pay for Claude Mythos 5.2. What does it cost, and how do we get it turned on?**

Willingness to pay isn't what unlocks it. Claude Mythos 5.2, Claude Mythos 5.1 and Claude Mythos 5 are limited-availability models, offered only to organizations verified through one of Anthropic's verification programs. The Cyber Verification Program is one example. To request access, apply to the program that covers your use case.

On price, Claude Mythos 5.2 runs $8 per million input tokens and $40 per million output tokens. The two earlier versions, Mythos 5.1 and Mythos 5, each cost $10 for input and $50 for output per million tokens. All three have a 1M-token context window and a 128K-token max output.